**`role: "system"` messages on Claude models that reject them**

Messages with `role: "system"` are accepted only by select Claude models. Claude Opus 4.7 is one that rejects them, with a 400 error. Leave these messages in your stored history, and build each request in the code that chooses the model, such as a router. For a model without support, omit the system messages from that request. Any instructions or tool changes the model needs go into the same request's top-level system prompt and tools.